**Q: Where do I set company-wide rules for individual Microsoft 365 tools in Claude? I looked and the tool list seems empty.**

Per-tool limits for everyone in your organization are available on Team and Enterprise plans. Open **Organization settings > Connectors**, use the menu in the **Microsoft 365** row, and select **See details**. If there are tabs, go to **Tools** or **Configuration**. Look for **Tool permission restrictions** or **Tool permissions**. An empty list means you have to connect your own Microsoft account first. Once tools are listed, each row has buttons for **Always allow**, **Always ask**, and **Blocked**, and hovering over a button shows its name.